Claude Code, Anthropic's AI coding assistant, automatically generates documentation across the codebase of Ramp, a financial operations platform. Anthropic's customer story on Ramp describes this documentation as comprehensive and says it improves the documentation process by supplying consistent, contextual information. The story notes that the information is useful for both current and future development at the company.